**The `duration_ms` field (Python Agent SDK)**

`duration_ms` is an optional `int` that gives the tool execution time in milliseconds. In the Python Agent SDK (`claude-agent-sdk`), it is declared on `PostToolUseHookInput`, the hook input for tool calls that succeed, and on `PostToolUseFailureHookInput`, the hook input for tool executions that fail. Both types mark it `NotRequired`, so the key can be missing from the dictionary that a hook callback receives.

```python
# Declared in PostToolUseHookInput and PostToolUseFailureHookInput
duration_ms: NotRequired[int]
```